It is the last day of the quarter, and a finance analyst at a marketing agency has been asked two questions about the company's Claude Enterprise plan: what the billing looks like and how much the teams have been using it. She opens the admin area, finds an unfamiliar set of headings, and starts guessing with Organization and then Products.

The heading she wants is Spend. In the new Organization settings menu, which is arriving on Claude Team and Enterprise plans, the Spend section holds both the Billing page and the Usage page. She selects the name Spend to show its pages, then opens Billing for the first question and Usage for the second. The menu shows each person only the pages they had before, so she will find these two there if she already had access to them.